Zoom's Team Chat API and Chatbot API differ in the credentials they require, as summarized in the Zoom plugin's Environment Setup guide in Anthropic's knowledge-work-plugins repository. The Team Chat API, used for user-level messaging, needs only the Client ID and Client Secret. The Chatbot API needs five: Client ID, Client Secret, Account ID, Bot JID and Secret Token. The Secret Token is the value used to verify webhook signatures.